Asana AI Teammates are expected to grow more capable over time, in the vision that Chief Product Officer Arnab Bose described to Anthropic. He sees them handling complex multi-step and multi-app workflows, learning from team patterns, and proactively identifying opportunities to move work forward by integrating with additional applications that enterprises use. Bose also said Asana is going to use Agent Skills to extend and systematize the work that Teammates are able to do.